Continued eligibility for zero data retention (ZDR) on Claude Platform works this way: an end customer who was eligible when you first served them with ZDR stays eligible, even after coming off Anthropic's eligibility list. End customers are your own customers. The rule holds unless Anthropic tells you otherwise. For Claude Opus 5.6, the end customer must be eligible when you first serve them with ZDR on or after February 1, 2027.